**Q: Stale incidents in oncall-kit: how long until it reacts, and what does it do?**

The `oncall-setup` skill in Anthropic's oncall-kit sets up two windows during Phase 2 (Interview). The first is how long an open incident stays quiet before it gets a "looks stale" nudge, with 24 hours suggested. The second is how long before the incident appears on the zombie list in the on-call handoff, with 72 hours suggested. Both figures are only suggestions, and humans set the final numbers under the kit's rule 15. The windows gate what Claude says and never what it changes, so passing one produces a nudge or a list entry.